**The `/` search key in Claude Code transcript mode**

In Claude Code's fullscreen rendering (a research preview), `/` opens a search bar once you are in transcript mode, the review view entered with `Ctrl+o`. Type your text to find matches in the conversation. `Enter` accepts the search, while `Esc` cancels it and puts you back at the scroll position you had before. After the search bar is closed, `n` jumps to the next match and `N` to the previous one.